**Changing tools and sending a one-turn reminder together**

To change the available tools at the same point where a one-turn reminder goes, a Claude API request needs two system messages. The `tool_addition` or `tool_removal` blocks go in a `role: "system"` message without `clear_at`, which is also where `output_config` belongs. The reminder goes in its own message with `clear_at: "next_user_message"`. Merging them fails with a 400 error, because that second kind, the turn-scoped system message (beta, header `mid-conversation-system-clear-at-2026-08-21`), can hold nothing except a string or `text` blocks.